A teaching assistant preparing a workshop wants to show students how a rule that keeps Claude from finishing early is laid out on disk. The `require-tests-run` example from the hookify plugin, in Anthropic's claude-plugins-official repository, is a single markdown file with two parts. The top part is YAML frontmatter, the settings block between the `---` lines:

```yaml
---
name: require-tests-run
enabled: false
event: stop
action: block
conditions:
  - field: transcript
    operator: not_contains
    pattern: npm test|pytest|cargo test
---
```

Four settings come first: the rule's name, its off state, the `stop` event and the `block` action. The `conditions` list follows them. Everything below the closing `---` is ordinary markdown, and that body is the message shown when the rule matches. In this example it starts with "Tests not detected in transcript!"